# How to audit model IDs in a repository and verify their replacements

This procedure finds five older Claude model IDs in a codebase and checks each successor through the Models API.

**1. Search for the IDs.**

```
grep -rnE "claude-3-7-sonnet-20250219|claude-3-5-haiku-20241022|claude-3-haiku-20240307|claude-sonnet-4-20250514|claude-opus-4-20250514" .
```

**2. Match each hit to its announcement.**

- `claude-3-7-sonnet-20250219` is Claude Sonnet 3.7, retired on February 19, 2026, after which every request returned an error. Claude Sonnet 4.6 was the recommended upgrade. Researchers could ask for ongoing access through the External Researcher Access Program.
- `claude-3-5-haiku-20241022` is Claude Haiku 3.5, retired the same day. Claude API requests returned an error, while Amazon Bedrock and Google Cloud still offered it. Claude Haiku 4.5 was recommended.
- `claude-3-haiku-20240307` is Claude Haiku 3, deprecated on February 19, 2026 with retirement scheduled for April 20, 2026. Its recommended successor was also Claude Haiku 4.5.
- `claude-sonnet-4-20250514` is Claude Sonnet 4, deprecated on April 14, 2026 with Claude API retirement scheduled for June 15, 2026. Anthropic recommended Claude Sonnet 4.6.
- `claude-opus-4-20250514` is Claude Opus 4, which shared those two dates: deprecation on April 14, 2026 and scheduled Claude API retirement on June 15, 2026. Anthropic recommended Claude Opus 4.8.

**3. Look up what the replacement supports.** Capability fields were added to the Models API on March 18, 2026, on both of these calls:

```
GET /v1/models
GET /v1/models/{model_id}
```

Each returned `max_input_tokens`, `max_tokens` and a `capabilities` object. Compare those values with any limits hardcoded near the old ID, and update the ID and the limits in the same change.